**Q: If I disclose that Claude helped write something, I've done my part. Why would I also add a line about responsibility?**

Because disclosure alone only reports that AI was involved. An AI diligence statement pairs the acknowledgment of AI's role with a commitment to take responsibility for the final output, and "who is responsible" is one of its five elements. In that element you affirm that you stand behind the finished work. This accountability piece is what turns a disclosure into a commitment. A plain sentence does the job, for example: "I used Claude to draft parts of this report, and I take responsibility for the final version."